**Where an admin accepts the EFS terms**

*EFS terms, Claude Platform on AWS. Where's the button?*

It's on the Grants or Programs page of the Claude Console, at platform.claude.com/settings/grants. Go there as an admin and click **Open Verification Portal**. After that, follow the instructions for accepting the terms on Claude Platform on AWS.

The entry point for the Enterprise Frontier Safeguards (EFS) terms is identical on Claude Models on Google Cloud (Anthropic managed): an admin, the Grants or Programs page, and the **Open Verification Portal** button. The instructions that follow are separate for each platform, so use the set named for yours. Accepting the terms is the first step toward offering EFS to your customers, and contacting your Anthropic account team comes next.